**Learning to build MCP servers and clients in Python**

Someone who wants practice building both servers and clients for the Model Context Protocol (MCP) can get it from Claude Academy. The hands-on work there uses the Python SDK. It suits a developer whose goal is to link Claude with outside services and data without defining and running each tool alone. The course that covers this is titled Introduction to Model Context Protocol.